The nine `anthropic-ratelimit-*` token headers below are Anthropic's standard rate limit headers, and none of them is included in responses from Claude in Microsoft Foundry:

- `anthropic-ratelimit-tokens-limit`
- `anthropic-ratelimit-tokens-remaining`
- `anthropic-ratelimit-tokens-reset`
- `anthropic-ratelimit-input-tokens-limit`
- `anthropic-ratelimit-input-tokens-remaining`
- `anthropic-ratelimit-input-tokens-reset`
- `anthropic-ratelimit-output-tokens-limit`
- `anthropic-ratelimit-output-tokens-remaining`
- `anthropic-ratelimit-output-tokens-reset`

Logic that parses these values has nothing to read on Foundry. Use Azure's monitoring tools to manage rate limiting instead.